**Showing retry progress when wrapping Claude Code**

An application built around Claude Code's non-interactive stream can tell its users that a request is being retried. After a retryable API error and ahead of the next try, the stream carries an event whose `type` is `"system"` and whose `subtype` is `"api_retry"`, known as `system/api_retry`. Not every retry is announced. From v2.1.246, a `401` or `403` rejecting an `apiKeyHelper` credential yields no event for the first two retries; events start with the third consecutive one, and its `attempt` number includes the two silent retries.